# Worked example: a Claude Desktop bootstrap rollout without MDM

A team with no device management hosts a bootstrap server, an HTTPS endpoint that returns each user's Claude Desktop configuration. Users import a small JSON file containing `bootstrapUrl` through **Developer → Configure Third-Party Inference… → Import configuration**. The server answers:

```json
{
  "$schemaVersion": 1,
  "inferenceProvider": "gateway",
  "inferenceGatewayBaseUrl": "https://llm-gateway.example.corp",
  "inferenceCredentialKind": "interactive",
  "inferenceModels": ["claude-opus-5", "claude-sonnet-5"]
}
```

The `$schemaVersion` of `1` declares the flat format, bootstrap-config-v1. A `2` would declare the nested bootstrap-config-v2, which is also what the app's JSON export produces. The marker is optional: when it is missing, the presence of any cluster key makes the client assume 2, and otherwise it assumes 1.

On a test laptop, a consent dialog appears. An inference base URL changes where requests are sent, and such values need approval by default when `bootstrapUrl` comes from a local file or user-scope registry policy. Values that point at local commands or credential files, or that change where a user signs in, are treated the same way, including `inferenceCredentialHelper` and its related keys, `inferenceVertexCredentialsFile`, the AWS profile keys, and connector or marketplace entries naming a local command or helper. The admin opens the desktop log, which lists the keys waiting for consent and later shows the tester's decision.

The team prefers to skip the prompt, so it sets `trustBootstrapDelivery` in the same local file, next to `bootstrapUrl`. Sending that one key through device management would be a mistake: the installation would become managed, and the app would ignore the whole local file along with its `bootstrapUrl`.